# Application or passthrough: two kinds of user profile compared

Anthropic's User Profiles API exists so that a platform can register the end customers it serves and have each request name its customer. Platforms serve customers in different ways, and the type `UserProfileAccessType` records which way applies. It describes how the platform uses the API on behalf of the entity that a profile represents, and it takes one of two values.

| | `"application"` | `"passthrough"` |
|---|---|---|
| What the platform sells | A product that uses the API behind the scenes | Raw inference, resold |
| Whom the profile stands for | An individual end-user of that product | The company the inference is resold to |

Take a platform that sells a writing tool to people, with the API working out of their sight. That arrangement is `application`, and a profile represents one person who uses the tool. A second platform resells raw inference to other businesses. That arrangement is `passthrough`, and a profile identifies one of the purchasing companies.

Both platforms register customers through the same endpoint, Create User Profile:

```
POST /v1/user_profiles
```

The call registers a single end customer and supplies an ID. The platform then sends that ID on the requests it makes for the customer.

The same API also defines an error-details object named `UserProfileBillingNotAuthorizedErrorDetails`. Its `error_code` field holds a fixed string that client code can match exactly:

```json
{ "error_code": "user_profile_billing_not_authorized" }
```